Before you can complete the sample AWS KMS key policy for a customer-managed encryption key (CMEK) on Claude Platform on AWS, you have to look up one value per workspace, and there are two places to get it. By hand, go to platform.claude.com/data-controls/retention (the Claude Console's Data retention page), select the workspace in the top dropdown, and read **Compartment ID** beneath **Encryption key**. From a script, call the Get Workspace endpoint and read the `compartment_id` field of the result.